Claude can trace every number and claim in an investment memo it drafted back to its source, showing exactly where each piece of information came from. To verify the memo, a user sends a follow-up such as: "Cite the exact source for each metric—I need to see platform name, date pulled, and which filing or transcript." The request can also target individual items, like the Q3 revenue number or specific competitor data points. The memo workflow uses capabilities available to Claude Enterprise customers, and its data connectors may require provider subscriptions or licenses.